A software architect joins a publishing company and is told that the site must soon carry recipes as well as articles. Before proposing anything, she needs to understand how the company's content is organized in Agility CMS and what would have to change.

Questions about structure go to `content-modeling`, one of the skills in the Agility CMS plugin for Claude. It explains, designs or changes the structure of an Agility CMS instance, and it covers content models, component models, page models, fields and containers. The skill is meant for a developer or architect asking how content is structured, which describes her position. She could start by asking Claude to explain the existing content models and their fields. From there she could ask it to design a model for recipes and then to make the change, since explaining, designing and changing all fall within the skill.